From memory, the maintainer of a knitting-pattern converter on Azure Container Apps typed two values into the Claude Console: a tenant URL without its ending, and the `api://<APP_ID>` string from the token request. The login to the Claude API is refused.

Workload Identity Federation (WIF) compares both values exactly against the Microsoft Entra token, so near matches fail with `401` `Authentication failed`.

The federation issuer's `issuer_url` has to equal the token's `iss` claim. For a v2.0 token:

```json
"issuer_url": "https://login.microsoftonline.com/<TENANT_ID>/v2.0"
```

The federation rule's `audience` has to equal the token's `aud` claim. For v2.0 tokens that is the client ID (a GUID) of the app registration representing the Claude API audience:

```json
"audience": "<APP_ID>"
```

Decode a real token and copy both claims from it. These values assume the decoded `ver` claim is `2.0` rather than `1.0`.